Memo creation, RFP (request for proposal) reviews and casework are among the tasks that agency staff can handle with skills, plugins and projects, because Claude works directly with the files on their desktop. Public sector teams that need to build or modernize the software systems behind public services can use Claude Code for that work. Anthropic offers both kinds of capability to agencies through Claude for Government.